**I manage our Claude Desktop configuration, and I've been reading up on desktopHome. My understanding is that setting it to off removes chat and Cowork together but Claude Code survives. Have I got that right?**

You have. `desktopHome` is the admin setting that controls unified Claude, the mode in Claude Desktop that combines chat and Claude Cowork. Setting `desktopHome` to `off` turns off both chat and Cowork, and Claude Code is left in place. The value does not disable Cowork alone, so users lose chat as well. Admins can apply `desktopHome` through MDM or a bootstrap server.